**Resuming a paused turn that uses server-side fallback**

Resuming a paused turn on a Claude API request with server-side fallback and Resumable Messages (beta) requires leaving two fields untouched: `model` and `fallbacks`. The turn is continued by whichever model paused it. That includes the fallback model, if a refusal had already moved the turn there before the pause. A retry on another model after a refusal works differently, because it changes `model` and leaves `fallbacks` out.